**Reply to a developer: building a cited help bot on the Claude API from team files**

You asked how to make Claude quote your team's Markdown guides, a CSV price list, a Word policy and a numbered checklist. The citations feature of the Claude Messages API returns the passages behind each claim, and it works with three document types. Plain text serves prose and simple text documents, PDF serves PDF files with text in them, and custom content serves lists, transcripts, special formatting, or cases that need finer citations.

Your `.md` guides and the `.csv` file are plain text already. You can upload them through the Files API, provided that you set the content type explicitly to `text/plain`. The upload returns an `id`, and that value goes into `file_id` when you reference the file. In Python:

```python
guide = {
    "type": "document",
    "source": {"type": "file", "file_id": file_id},
    "title": "Onboarding Guide",
    "context": "Maintained by the support team, revised each quarter",
    "citations": {"enabled": True},
}
```

If you upload a PDF later, its `source` has exactly this shape too.

The Word policy needs an extra step. Formats such as .docx and .xlsx are outside what the `document` block supports, so convert the policy to plain text and place that text directly in the message content.

For the checklist, consider custom content, since lists are one of the cases that it is recommended for. Each item can be its own block.

You also wanted to tell Claude who maintains each guide. Put that in `context`, as shown above. It carries information about the document without becoming a cited passage, while `title` gives the document its name.